**Do I have to reconnect my email and calendar every time I start a new Cowork task?**

No. In Claude Cowork, connectors are set up once. A connector is how Claude reaches into an app where your work already happens, such as your email, your calendar, your team messaging tool, your CRM, or your cloud storage. After the initial setup, you decide per task which ones Claude should use: open the + menu in the message box and toggle connectors on or off. For one task you might switch on only your calendar, and for the next you might turn on messaging and cloud storage instead.